`web_search_20260209` and `web_fetch_20260209`, along with their later versions, are the current web search and web fetch tools in the Claude API. They set a minimum on the code execution version, the sandbox in which Claude runs commands: it must be `code_execution_20260120` or later. Of the three current versions, `code_execution_20260120` and `code_execution_20260521` satisfy this, while `code_execution_20250825` predates the minimum.